`export-issuer`, a `cma-server` command in self-hosted Claude Managed Agents, writes the agent identity public keys to `issuer-files/.well-known/`. It follows key creation, which runs at the top of the extracted archive:

```bash
mkdir -m 700 agent-identity
openssl genpkey -algorithm RSA -pkeyopt rsa_keygen_bits:2048 -out agent-identity/signing-key.pem

CMA_AGENT_IDENTITY__ISSUER=https://agents.example.com \
CMA_AGENT_IDENTITY__KEY_FILE=./agent-identity/signing-key.pem \
  ./cma-server export-issuer -out issuer-files
```

The two environment variables supply the issuer URL and the key's path. Running these commands again can overwrite your key and publish a different one, after which receivers (MCP servers and gateways) refuse your servers' tokens.